Two places supply the workspace ID that a Claude Rate Limits API workspace request needs in its path. For a one-off check, the Claude Console shows IDs under Workspaces at `platform.claude.com/settings/workspaces`. For automation, the List Workspaces endpoint returns them, with one catch: the default workspace is omitted from the list unless the request sets `include_default=true`. A loop built on the plain list would skip that workspace's rate limits.